**Q: Any Claude plugins for sales, accounting or HR systems?**

Anthropic named three when it announced its upgrade to interactive connectors: plugins from Salesforce, NetSuite and Workday. The Salesforce and Workday plugins were marked as beta, while NetSuite's carried no beta label. All three come with built-in skills. Anthropic gave an example for each kind of team: sellers can prep for a call, accountants can analyze financial data, and HR teams can handle time off and expenses. The plugins were described in the article "More ways to work with Claude: Sheets, Whiteboards, and Interactive Connectors."